**Silly question maybe, but once I've created a Claude tool runner, is there some universal method I call to step through it? I bounce between Java, PHP and Ruby.**

No universal method exists. The beta tool runner yields Claude's messages one at a time, and each SDK uses its language's ordinary iteration style:

```java
for (BetaMessage message : runner) {
    IO.println(message);
}
```

```php
foreach ($runner as $message) {
    // inspect $message->content
}
```

```ruby
runner.each_message do |message|
  # inspect message.content
end
```

In Java, `runner` is a `BetaToolRunner` that works in an enhanced `for`. PHP uses `foreach`, and Ruby takes a block through `each_message`. On every pass, the runner checks whether Claude requested a tool, runs it, and sends the result back. The loop ends when Claude returns a message without a tool use, or when it reaches the maximum iteration count if you set one.